When a piece of data was written determines whether an organization's own key protects it in Claude's storage. Writes that come after the key takes effect can be covered, subject to what the product in use places under the key. Writes from before that moment are left out. An organization accepts this limit when it adopts customer-managed encryption keys (CMEK), where Anthropic encrypts certain data at rest with a customer-held key.